**Our cloud admin is asking what Anthropic gets when we link an account for Claude, and whether it's permanent. What do I tell her?**

Linking a cloud account to your Anthropic organization includes a step in which you grant verification access. That grant gives Anthropic read access. The access isn't identical everywhere: it differs by cloud, so your admin should review what applies to AWS, Google Cloud, or Microsoft Azure, whichever you're linking.

The grant doesn't have to be permanent, since your organization can remove the access later. Keep that separate from the link itself, though. Removing access is something you can do, while unlinking the account or moving it to another organization is something only Anthropic can do.